**Q: I set a `/goal` in Claude Code, walked away, and came back to find it waiting for permission to run the tests. I thought goals were hands-off?**

A goal keeps new turns starting until your completion condition resolves, but it leaves your permission mode unchanged. In Manual mode, Claude still asks before any tool call that your settings don't already allow, and a test command can be one of those. To let goal turns run unattended, run `/goal` in auto mode, the permission mode that approves tool calls within a turn. That way auto mode handles the tool approvals while `/goal` handles starting each new turn.